A mobile developer wants to try a diff-stepping add-on for Claude Code once before deciding whether to keep it. The add-on is the Replay Theater mod, which needs Claude Code 2.1.287 or later, and the commands run from the `claude-code/mods` folder of a clone of its repository:

```bash
git clone https://github.com/anthropics/claude-code-playground.git
cd claude-code-playground/claude-code/mods
```

She checks the plugin first, then loads it for one session:

```bash
claude plugin validate ./replay-theater
claude --plugin-dir ./replay-theater
```

If she decides to keep it, she adds the folder as a local marketplace and installs the mod from there:

```bash
claude plugin marketplace add ./
claude plugin install replay-theater@claude-code-playground-mods --scope user
```

The same marketplace, `claude-code-playground-mods`, also holds the other mods in that folder, such as `token-weather`.